Prompt caching for Claude Code may not be available in every Amazon Bedrock region. The sign to watch for is cache token counts that never rise above zero. In that situation, look up the supported models, regions, and limits for prompt caching in the Amazon Bedrock documentation at https://docs.aws.amazon.com/bedrock/latest/userguide/prompt-caching.html#prompt-caching-models.